An outside consultant is assessing a furniture retailer. The CEO speaks warmly about AI in meetings, yet store openings and other priorities keep competing for attention. The consultant has to put a number on how strongly leadership backs the effort.

Executive commitment is one of eight dimensions in the readiness matrix of Anthropic's Enterprise AI Transformation Guide for Retail, and it has three levels. A score of 1-2 ("Building foundation") applies when AI is viewed as an IT project. A score of 3-4 ("Growing capability") describes a CEO who is interested but has competing priorities. A score of 5-6 ("Transformation ready") describes a CEO championing AI with a multi-year commitment.

The furniture retailer matches the middle description, so the consultant records a 3 or 4 and adds it to the other seven scores.